**Turning Claude's file requests into results with Python**

A reply from Claude can mix explanatory text with text editor tool requests, and only the requests need running. For each one, the application executes the file command, keeps the output, and labels it with the request's `id` so that it can be returned to Claude. With the Python SDK, that means checking `content.type == "tool_use"` on every block of `response.content`. In this code, `handle_editor_tool` is your function that carries out the command:

```python
for content in response.content:
    if content.type == "tool_use":
        result = handle_editor_tool(content)
        tool_result = {"type": "tool_result", "tool_use_id": content.id, "content": result}
```